An agent that narrates between its tool calls makes users wait for that extra text, so tell it to skip the commentary. Other ways exist to shrink what Claude writes on the Claude API. Routine turns, or the whole workload, can run at reduced effort if you can accept some loss of accuracy. For the answer itself, prompt for a brief format, or constrain the response with structured outputs.